**When Claude Code throws away an old MCP discovery-cache entry**

Four hours, or 14400 seconds, is the default age limit for an entry in the MCP (Model Context Protocol) discovery cache of Claude Code. Starting Claude Code with an entry past that age causes the entry to be dropped, and the server is connected at startup as though the cache were off. The limit comes from `MCP_DISCOVERY_CACHE_MAX_STALE_S`, which can go no higher than 7 days. Releases earlier than v2.1.238 used 24 hours (86400) by default and left the value uncapped.